**New here, sorry if this is obvious. Where do I click to give Cowork a task?**

On desktop, web, and mobile, chat and Claude Cowork (a paid-plan feature) share one home. Find the message box, select "Cowork" in its bottom left corner, and describe your task. Selecting "Chat" returns you to a regular conversation.

On the web, go to claude.ai and find the "Home" tab. On a phone, open the latest Claude for iOS or Claude for Android. On a computer, open the latest Claude Desktop app. If the desktop or mobile app shows no Cowork option, update it.

One exception applies: accounts with the new Claude experience, which combines chat and Cowork, have no "Cowork" option at all. There you describe the task in any conversation.